**My service picks up Claude Managed Agents sessions that other code created. How does it know which way to answer tool calls?**

Read `async_tools` on the session response (Java, PHP: `asyncTools`; C#, Go: `AsyncTools`) and choose your handling from it. Async tools, in the Managed Agents beta, let the agent work while calls run, so those sessions need an answer to each call when its event arrives. In Python, given a session response:

```python
print(session.id, session.async_tools.type)  # sesn_01... enabled
```

Parse it leniently. If `async_tools` carries a `type` (C#, Go: `Type`) or a field that your code doesn't recognize, tolerate it instead of failing.